Mei, a cloud administrator for an online bookstore, needs the ARN that identifies her team's container of agent memories on Amazon Bedrock. A colleague warns her that the value Terraform returns might belong to an IAM role, and she also wants to know whether it could shift later.

The value to read is `resource_arn`, a read-only String on the `anthropic_beta_bedrock_memory_store` data source of the Anthropic Terraform provider. The data source retrieves a memory store, a named container for agent memories. `resource_arn` is the ARN of the memory store itself, not of an IAM role, and it never changes.

```hcl
data "anthropic_beta_bedrock_memory_store" "catalog" {
  memory_store_id = "memstore_..."
}

output "store_arn" {
  value = data.anthropic_beta_bedrock_memory_store.catalog.resource_arn
}
```

One case needs handling in Mei's configuration: `resource_arn` is null for a store that was created without an ARN.